**My poll loop hung even though I set a 120-second timeout**

*I wrote my own Python loop to fetch events from a Claude Managed Agents session (beta). It uses `httpx.Timeout(120)`, which I understood to mean that a call can never exceed two minutes. One call blocked far longer than that. An earlier version with `requests` and `timeout=(5, 60)` did the same. Why?*

Neither setting caps the total duration of a call. The read timeout in both `timeout=(5, 60)` and `httpx.Timeout(120)` applies per chunk, and its clock resets whenever a byte arrives. A response that trickles in slowly keeps resetting the timer, so it can block forever without the timeout firing.

For a true limit, track `time.monotonic()` at the loop level and exit explicitly, or wrap the call in `asyncio.wait_for()`. The preferred route is the SDK's `client.beta.sessions.events.list(session_id=session.id)` in place of raw HTTP calls.